The `/ip-legal:fto-triage` skill in Anthropic's claude-for-legal ip-legal plugin closes each freedom-to-operate triage with a next-steps decision tree, following the `## Outputs` section of the plugin's CLAUDE.md. There are five default branches: draft the X, escalate, get more facts, watch and wait, and something else. Claude is told to customize these options to what the triage just produced, since they are "a starting point, not a lock-in." The choice among the branches belongs to the lawyer.